**Getting a 400 with `report_page_too_large` from the Claude cost report. Fix?**

Lower your `limit`. The Claude API's legacy `GET /v1/organizations/cost_report` endpoint responds with HTTP status 400 and `error.details.error_code` set to `report_page_too_large` when the page you requested contains more usage than one page can hold. `limit` is the maximum number of daily buckets per response, so a smaller value puts less usage on each page.

```bash
curl -G https://api.anthropic.com/v1/organizations/cost_report \
    -H 'anthropic-version: 2026-10-21' \
    -H "Authorization: Bearer $ANTHROPIC_API_KEY" \
    -d 'starting_at=2025-08-01T00:00:00Z' \
    -d 'limit=3'
```

Then page through the rest of the range: while `has_more` is true, send the response's `next_page` value as the `page` parameter.